Claude Fable 5 needed about 22% fewer steps than Opus 4.8 to reach a solution in JetBrains's evaluations, as JetBrains CTO Vladislav Tankov reported to Anthropic in August 2026. He also described a difference on Java tasks. Opus 4.8 repeatedly tried to pull in outside resources that almost never help in JetBrains's environment, whereas Claude Fable 5 skipped that entirely and worked with the code in front of it.